Two developers want older history in their Claude API conversations replaced by a summary. The first wants to choose the exact point at which the summary gets written. The second would rather state a token count once and have the API act whenever the input grows that large. Claude Platform supports both approaches side by side. The first developer needs on-demand compaction, and the second needs threshold compaction, the automatic kind, which is in beta.